**Managed Agents on the Claude API: are classifier refusals stable there, and is Claude Mythos 5.2 covered?**

They're in beta, and Claude Mythos 5.2 isn't on the list. A classifier refusal is what you get when a safety classifier declines a request, and in Managed Agents it ends the agent's turn and leaves the session idle.

On the Claude API, the Managed Agents beta covers nine models: Claude Fable 5.2, Claude Fable 5.1, Claude Fable 5, Claude Opus 5.6, Claude Opus 5.5, Claude Opus 5, Claude Sonnet 5.6, Claude Sonnet 5.5 and Claude Haiku 5.5. None of the Claude Mythos models (5.2, 5.1 or 5) appears there, although all three are listed for the Messages API on the Claude API, where the status is Available.